Requests that reach a customer-held Enterprise Frontier Safeguards (EFS) bucket on Amazon S3 without secure transport are refused, whatever the action and whoever the principal. The Terraform setup file expresses this as a deny on `s3:*` for the bucket and its objects:

```hcl
Condition = {
  Bool = { "aws:SecureTransport" = "false" }
}
```

The statement is named `RequireTls`. The same policy lets the S3 service write inventory reports to `inventory/` and `safeguards-data/inventory/`, provided they come from this account and this bucket with the ACL `bucket-owner-full-control`; that grant is `S3DeliversInventoryReports`.